Four sites were corrected after just one test failed, because the response was to amend a rule and then sweep for the pattern, which turned up three further places that no test covers. The pattern came from tinyexpr's C code, where NULL signals both allocation failure and structural parse errors; the rulebook said nothing about it, and the Rust translation treated the two alike. The run notes of the Claude Code Migration Kit cite this Run 2 episode as proof on receipts of the fix-the-rule-not-the-instance loop.